Base64 text labeled `"image/png"` is how Anthropic's example driver for the beta browser toolset returns a capture to Claude. The tab comes from `tab_id` on a `BetaBrowserScreenshotInput`. A TypeScript driver returns a plain object `{ data, mediaType }`, while Python builds `BetaScreenshotResult(data=data, media_type="image/png")`. The member doing this is `screenshot`, and `pngBase64` is a method of your own backend.

```typescript
protected override async screenshot(
  ctx: BetaToolsetCallContext,
  input: BetaBrowserScreenshotInput
): Promise<BetaScreenshotResult> {
  return { data: await this.backend.pngBase64(input.tab_id), mediaType: "image/png" };
}
```